**Reporting that a browser call changed nothing (Claude Messages API)**

A browser toolset call may open no tabs and touch no downloads. In a Claude Messages API request (`POST /v1/messages`), the caller signals this by omitting a field rather than sending `[]`. The field is `state_changes`, found on the `browser_state` block inside `tool_result` content, and its minimum length is 1, so an empty array falls outside its bounds. Calls that did open tabs or change a download's state list those effects there, up to 200 entries. The block below describes a call with no side effects:

```json
{
  "type": "browser_state",
  "tabs": [{"tab_id": "main", "title": "Home", "url": "https://example.com/home", "active": true}]
}
```